# Troubleshooting: things missing after switching Claude Managed Agents to a self-hosted sandbox

This entry covers Claude Managed Agents (beta) agents moved from a cloud environment, where Anthropic runs the sandbox, to a `self_hosted` environment, where your worker program executes bash and file tool calls on your own hosts.

**A language runtime or package the agent used before is gone.** Preinstalled runtimes and packages belong to the cloud sandbox. A self-hosted sandbox holds only what the worker provides, so supply the missing software on your side.

**Input files or the GitHub repository aren't in the sandbox.** The `file` and `github_repository` session resources are given up with self-hosting. Staging inputs and mounting the repository now fall to you.

**Skills in a repository are no longer discovered.** Repository skill discovery works in cloud environments only. Your skills themselves carry over in a switch; the discovery feature is what stops.

**Environment variable credentials from a vault don't apply.** That vault feature is another one limited to cloud environments.

**Memory stores are unavailable.** Check the platform. On the Claude API, memory stores carry over, and the worker downloads them to `/mnt/memory/` and syncs them. On Claude Platform on AWS and Claude Models on Google Cloud (Anthropic managed), only cloud environment sessions can use memory stores, so they are left behind by the switch. If the agent needs them on those platforms, run its sessions in a cloud environment.